Dormant privileged users, incomplete offboarding, bypassed single sign-on (SSO), public artifacts, exposed tunnel secrets, and ungoverned Model Context Protocol (MCP) servers are risks that one Claude Compliance API integration helps security teams bring to light. Silverfort does this by placing Claude identities and their activity in a unified identity graph, which also supports access investigations. A Claude Enterprise organization needs its Primary Owner to enable the Compliance API first.